# Troubleshooting the Rust MCP weather server (`rmcp`)

These entries apply to the Model Context Protocol (MCP) weather server written in Rust, whose tools are `get_alerts` and `get_forecast`.

## The result says "Unable to fetch alerts for XX."

`get_alerts` produces this message when its request to the National Weather Service API fails. It arrives as `Ok(CallToolResult::error(...))`, a tool error result, and not as an `Err(ErrorData)`. The request comes from this helper:

```rust
async fn make_nws_request<T: DeserializeOwned>(url: &str) -> Result<T> {
    let client = reqwest::Client::new();
    let rsp = client
        .get(url)
        .header(reqwest::header::USER_AGENT, USER_AGENT)
        .header(reqwest::header::ACCEPT, "application/geo+json")
        .send()
        .await?
        .error_for_status()?;
    Ok(rsp.json::<T>().await?)
}
```

Three `?` operators mark the places to check: sending the GET, the `error_for_status()` check, and deserializing the JSON into `T`. Lowercase input is handled already, since the tool uppercases the state before requesting `{NWS_API_BASE}/alerts/active/area/{state}`. Confirm that the value is a two-letter US state code such as CA or NY.

## Output schema properties have no descriptions

Descriptions come from `///` doc comments on the fields of the output type. That type must derive `JsonSchema`, as in `#[derive(Debug, Serialize, JsonSchema)]`, for the server to advertise its shape as the tool's output schema. Add a doc comment above each field that needs explaining.

## Input and output derives are mixed up

Output types derive `Serialize`, whereas tool input structs derive `serde::Deserialize`. Both derive `JsonSchema`. The alerts input, `MCPAlertRequest`, has the single field `state: String`, and the forecast input is declared this way:

```rust
#[derive(serde::Deserialize, JsonSchema)]
pub struct MCPForecastRequest {
    /// Latitude of the location.
    latitude: f32,
    /// Longitude of the location.
    longitude: f32,
}
```